# Decision guide: model ID or inference profile for Claude on Amazon Bedrock?

Of the three things that a request to Claude on Amazon Bedrock requires (a Bedrock Runtime client for the connection, a model ID naming the model to run, and a user message with the input text), the model ID is the tricky one. The difficulty comes from AWS regions, since some models aren't available in some regions.

**Option 1: a plain model ID.** The request works only if the model exists in the region that you chose. Otherwise you get a cryptic error stating that the model doesn't exist. If Claude Sonnet were available in us-west-2, for example, a request made from us-east-1 would fail. With this option, tracking which models are in which regions is your job.

**Option 2: an inference profile ID.** An inference profile knows that a model is available in several regions, such as us-west-2 and us-east-2. AWS automatically sends the request on to a region that hosts the model, even if your client connects from somewhere else.

| Your situation | What to do |
|---|---|
| You connect from a region that doesn't host the model | Use an inference profile |
| You don't want to track model availability by region | Use an inference profile |
| You saw an error that the model doesn't exist | Check regional availability, then use an inference profile |

The Claude Academy course on Claude with Amazon Bedrock takes the second option. Its Python examples use Claude Haiku 4.5, store the inference profile ID in `model_id`, and pass that variable as `modelId` in requests:

```python
model_id = "us.anthropic.claude-haiku-4-5-20251001-v1:0"
```